The `model` of a `fallbacks` entry has to meet several conditions in server-side fallback, the Claude API beta that retries refused requests. It must be one of the requested model's permitted fallback models. After aliases resolve, it must differ from the requested model and from every other entry. The API also validates before the first model runs: with settings resolved, the request must be valid as a direct request to each named model. A request with forced tool use, for example, needs every listed model to accept forced tool use.